How much of the internet should a museum's exhibit-writing agent be able to reach from its container? The curator-turned-developer wants wide access while prototyping and a short list of destinations once the workflow settles. In Claude Managed Agents, the `networking` block of an environment (the reusable template that containers are created from) offers two policy types. `unrestricted` gives full egress, meaning outbound traffic, except for a general safety blocklist. `limited` denies by default, and access opens only through `allowed_hosts`, `allow_package_managers` and `allow_mcp_servers`. The prototype fits `unrestricted`. The settled workflow fits `limited`:

```json
{
  "networking": {
    "type": "limited",
    "allowed_hosts": ["api.example.com"]
  }
}
```

The `networking` block does not apply to self-hosted environments, where the developer controls egress. Updating an environment changes only new containers, so existing sessions keep their original configuration.